Claire, a platform engineer, is planning a dependency upgrade with three Claude Code helpers. She wants the one that only reviews code to start under a strict permission mode, and the one that runs builds to start under a looser one, with both choices made at the moment she creates them.

Her helpers would be teammates in a Claude Code agent team, an experimental feature that is disabled by default and enabled by setting `CLAUDE_CODE_EXPERIMENTAL_AGENT_TEAMS=1`. The main session acts as lead and spawns teammates, which are independent Claude Code instances. One current limitation is that there are no per-teammate permission modes at spawn, so Claire can't pick a different mode for each teammate as it is created.

If her real aim is to keep the build teammate from interrupting her, she can pre-approve common operations in her permission settings before spawning teammates, which results in fewer prompts.